`unlimitedStorage` is a permission that Claude in Chrome requires for installation and use. Claude in Chrome is the Google Chrome extension, offered on paid Claude plans, through which Claude reads, clicks, and navigates websites. Chrome sets normal limits on how much data an extension can store, and `unlimitedStorage` lets Claude keep more data locally than those limits allow. One example of such data is the complex instructions for a detailed workflow.